**Our team runs Claude through Microsoft Foundry and signs in with Entra ID. How do I set up a client in Go, and must it be an API key?**

An API key is not the only choice. The Anthropic Go SDK supports Microsoft Foundry through its `foundry` package:

```go
import "github.com/anthropics/anthropic-sdk-go/v2/foundry"
```

Create the client with `foundry.NewClient(cfg)`, passing a `foundry.ClientConfig` value. On that config, set `Resource` along with a credential: `APIKey` for key authentication, or `AzureADTokenProvider` for Microsoft Entra ID, which is the field that fits your setup.

For key authentication, you can also supply the values through the environment variables `ANTHROPIC_FOUNDRY_API_KEY` and `ANTHROPIC_FOUNDRY_RESOURCE`. The documented call `foundry.NewClient(cfg)` has the config as its only argument, with no context.